**The `-p` flag and background commands in Claude Code**

The `-p` flag runs Claude Code in non-interactive mode. It treats background commands differently depending on their origin. For a background command that the main conversation started, the `-p` run can wait after it has produced its result. For background commands that a background subagent started (a subagent is an agent with its own context window that handles a task), Claude Code stops them at the point where the `-p` run exits.